`/corporate-legal:matter-workspace list` is the subcommand in the corporate-legal plugin of Anthropic's claude-for-legal repository that prints an overview of matter workspaces, the per-client or per-engagement folders the plugin keeps apart. It enumerates `matters/*/matter.md` and reads each file's front-matter or first few lines to extract the status. The output is a table with this header:

```markdown
| Slug | Client | Matter type | Status | Opened | Active |
|---|---|---|---|---|---|
```

An asterisk (`*`) marks the currently active matter. If any matters exist in `_archived/*`, they appear under a separate "Archived" heading.